A document sent to the beta Claude Messages API can be given a name of up to 500 characters, and at least 1, through the optional `title` field. Accompanying text goes in `context`, which is also optional but cannot be an empty string. Citation settings use an optional `citations` object with a boolean called `enabled`. All three fields sit beside `source` on a content block with `type: "document"`.

```json
{
  "type": "document",
  "source": {"type": "text", "media_type": "text/plain", "data": "Agenda: budget review."},
  "title": "Meeting notes",
  "citations": {"enabled": true}
}
```